# When F6 does nothing in Claude Docs, Slides, or Design

Pressing F6 in a Claude doc, deck, or design may have no effect, since certain browsers reserve that key for their own toolbars. All three editors (Claude Docs, Claude Slides, and Claude Design) take a second shortcut for this case. Mac users press Cmd+F6, and Windows users press Ctrl+F6. On a Mac laptop whose top row is set to brightness and volume, function keys also need Fn held down.